`anthropic-version`, `anthropic-beta` and `anthropic-workspace-id` are the three optional headers of List User Profiles (`GET /v1/user_profiles`), a beta endpoint of the Claude API. `anthropic-version` and `anthropic-workspace-id` each take a string, while `anthropic-beta` takes an array of `AnthropicBeta` values. A request can set the version like this:

```
-H 'anthropic-version: 2026-10-21'
```